**What your test user must set while approving**

Say you try your app with a second Claude organization of your own as the test customer. Your test user signs in on the approval page, selects that organization and approves, but one more input is required because the app hasn't gone live. Until a Linked billing app is live (the feature is a Claude Platform OAuth beta), whoever approves the link also has to set a spend cap for the app.